"227 passed, 1 failed: test_login" is the outcome of the `run_tests` call, so in an async tools conversation on the Messages API it goes to that call, `toolu_01`. The pending `wait` call, `toolu_02`, gets a different block that says just "A result arrived.":

```json
[
  { "type": "tool_result", "tool_use_id": "toolu_02", "content": "A result arrived." },
  { "type": "tool_result", "tool_use_id": "toolu_01", "content": "227 passed, 1 failed: test_login" }
]
```

What pairs each answer with the right call is its `tool_use_id`. Async tools work on Claude Opus 4.8 and newer models and need no beta header of their own.